The Update Bundle Credential endpoint, part of the beta Claude Tag area of the Claude API, accepts four body parameters: `allowed_hosts`, `auth`, `display_name` and `path_prefixes`. All four are optional, and any field omitted from the request stays unchanged on the credential, which is a secret a Bundle holds for an outside service. The update is all-or-nothing: when one field is refused, none of the fields is stored. This body changes only the name:

```json
{
  "display_name": "Internal billing API"
}
```